**What Remove deletes**

**Remove**, next to an import under **Import history** in Claude Desktop on third-party (3P), can't be undone. It deletes:

* All sessions that the import brought, with anything added to them since.
* The projects that the import made (Claude Desktop 20.24353.0 or later keeps a project in which the user started a session).
* The designs and slide decks that the import brought, with the user's changes.

The deleted projects' folders stay on the computer, and sessions that the user started in those projects stay in the app.